Some retrieval tasks need only a slice of what gets downloaded: one section of a long document, the structured data on a webpage, or the relevant passages of a PDF. Others mainly need lower token costs on large documents. On Claude Platform, all four needs point to web fetch with dynamic filtering, where Claude filters the fetched content using code it writes. It requires `web_fetch_20260209` or a later tool version, and a Claude 4.6 or later model or Claude Mythos Preview.